**Authentication option: OAuth (pre-registered app)**

**OAuth (pre-registered app)** is an **Authentication** choice for a Claude for Government connector, which links Claude to a service's Model Context Protocol (MCP) server. Each member signs in, and the sign-in goes through an app that the administrator registers with the server's sign-in provider ahead of time. It is the right option when the provider has the administrator create an app and copy its client ID.